Monday morning, an engineer at a meal-kit company returns to a half-finished job. On Friday the bucket test failed, she closed the browser, and a colleague has since fixed the AWS side.

She needn't start over. For Enterprise Frontier Safeguards (beta) customer-owned storage on Amazon S3, the Claude Console offers two ways to rerun the check. With the **Connect storage** dialog still open, click **Test again**. With it closed, go to **Storage destinations**, click **Finish setup**, and then click **Test setup**. A test that still fails should be reported to your Anthropic account team.

One limit applies: **Finish setup** holds on to the AWS account and bucket name entered originally. If the fix had called for a new bucket name, she would have to begin afresh with **Connect storage**.